To stop a parking-permit help bot from looking up the fee table so often, a city developer writes a permanent paragraph into its Claude API system prompt. Her savings estimate counts only the lookups avoided.

The estimate is missing a debit. A standing directive rides every request, including those where it changes nothing, so the edit must be charged its own token mass. It is worth keeping only if the saving exceeds that charge.

The charge should use the real cache-adjusted price, which reflects how much of the text is billed as cached input. Flat and cache-adjusted accounting of the same run can diverge widely, so the pricing basis should be locked and stated up front. She can do the arithmetic on paper with the rate card for her model: directive tokens times requests at that price, set against the lookups saved. The bot's eval then confirms the net figure.